Priya has just been asked to connect her company's support site to Zoom Contact Center, and she wants one checklist of settings before she creates her configuration file. The Zoom plugin in Anthropic's knowledge-work-plugins GitHub repository (`partner-built/zoom-plugin`) has a contact-center skill, and one of its reference files lists the standard `.env` keys for Zoom Contact Center integrations. A `.env` file holds environment variables, the named settings that an application reads. The nine keys are:

```
ZOOM_CLIENT_ID
ZOOM_CLIENT_SECRET
ZOOM_REDIRECT_URI
ZCC_CHAT_ENTRY_ID
ZCC_VIDEO_ENTRY_ID
ZCC_ZVA_ENTRY_ID
ZCC_CAMPAIGN_API_KEY
ZCC_WEB_API_KEY
ZCC_SCHEDULED_CALLBACK_API_KEY
```

For each one, the reference says when it is required, what it is used for and where to find it. Most keys are tied to a particular flow or mode, such as video engagement or scheduled callbacks, so Priya can check which ones match what she is building.